**Refresh token expiry and operator service account changes**

The refresh token's 1-year expiry and a change of operator service account are two relink causes that you can see coming in Linked billing (Claude Platform OAuth, beta). Both concern connections that have a refresh token, which come from approving `offline_access`. Link the customer again when that token is close to expiring. Do the same after you change your app's operator service account, but only for customers whose OAuth tokens you use. Relinking means an unlink followed by a new approval.